"Daily order report" is the example deployment in the sample response of the Claude API's List Deployments endpoint, part of the Managed Agents beta. It runs every weekday morning and compiles the previous day's orders into a report. Its `initial_events` array holds one `user.message` event whose text is "Compile yesterday's orders into report.md."

```json
"initial_events": [
  {
    "content": [
      {"text": "Compile yesterday's orders into report.md.", "type": "text"}
    ],
    "type": "user.message"
  }
]
```